# Design note: deciding whether a revised Agent Skill is an improvement

**Goal.** We edited an existing Agent Skill and need to know whether the new version beats the old one. The previous version, snapshotted before editing, is the baseline, and each test case runs against both.

**Cost is recorded per run.** When a run completes, its token count and duration go into `timing.json`, for example `{"total_tokens": 84852, "duration_ms": 23332}`. Quality alone can't settle the question. A version that is far better but triples token usage presents a different trade-off from a version that is better and also cheaper.

**The delta frames the trade-off.** The `delta` object in `benchmark.json` holds the differences in `pass_rate`, `time_seconds` and `tokens`. Extra time and tokens are the cost, and a higher pass rate is the return. As reference points, 13 additional seconds for a 50-percentage-point gain is probably worthwhile, whereas twice the tokens for 2 points might not be.

**Early statistics are read cautiously.** Our first iterations use 2-3 test cases with one run each. At that scale we rely on raw pass counts and the delta, since `stddev` is meaningful only with multiple runs per eval. We will use it once the test set is larger and each eval is repeated.

**Ties on assertions go to blind comparison.** Assertions are pass/fail statements about the output, and both versions may satisfy all of them while differing significantly in overall quality. To see that difference, we show both outputs to an LLM judge and conceal which version produced each. The judge applies its own rubric to organization, formatting, usability and polish, without bias toward the version that "should" be better. This complements assertion grading, which we still perform.